**My script saves plugin archives under the filename the Plugins API sends back, and I assumed that name was unique. Some files got overwritten. What happened?**

That filename isn't unique. Download Plugin Version Archive, part of Anthropic's Plugins API for Claude Enterprise organizations, returns the archive as the response body with `Content-Type: application/zip`. It arrives as an attachment, and the attachment's filename is derived from the Plugin's name, so different downloads can share it. Build your own name from the two IDs in the request path, `/v1/organizations/plugins/{plugin_id}/versions/{version}/content`. Combining the `plugin_id` value with the `version` value and adding `.zip` gives each saved archive a name tied to exactly one Plugin Version.